**Q: Got `PR Steward hasn't started: your organization has no extra usage available`. Who fixes this, and will it start on its own afterwards?**

An Owner of your Claude organization fixes it by adding usage credits or raising the spend limit in **Organization settings > Usage** (claude.ai/admin-settings/usage).

How PR Steward, Claude Code's GitHub pull request feature, starts afterwards depends on the situation:

- If you had asked PR Steward to start, it starts when you ask again.
- If you hadn't asked, it starts at the next push to the pull request.
- On a pull request that a bot opened, comment `@claude steward` instead.